What is the least that Fatima, a backend developer, must write to get a warning working? And what changes when she wants to check both a file's name and the text being added?

The writing-hookify-rules skill of the hookify plugin (anthropics/claude-plugins-official) gives a minimum viable rule: a markdown file whose frontmatter has `name`, `enabled: true`, `event` and `pattern`, followed by the message.

```markdown
---
name: my-rule
enabled: true
event: bash
pattern: dangerous_command
---

Warning message here
```

For several checks, a `conditions` list replaces the single `pattern`. Each item has a `field` to inspect, an `operator` that says how to match, and its own `pattern`.

```markdown
---
name: my-rule
enabled: true
event: file
conditions:
  - field: file_path
    operator: regex_match
    pattern: \.ts$
  - field: new_text
    operator: contains
    pattern: any
---

Warning message
```

All conditions must match for the rule to trigger.